Teams planning to move a custom Messages API loop onto managed infrastructure should know that they are adopting a beta feature. Claude Managed Agents, which stores conversation history server-side and runs built-in tools in a session sandbox, has beta status on every platform that offers it. The beta header that it uses is `managed-agents-2026-04-01`.